An architect at a fintech company, Rahul, has a working agent on his laptop and a blank deployment plan. His team's meeting went in circles because some people argued about how long containers should stay up while others argued about which platform to use.

Those are two separate questions when hosting the Claude Agent SDK. The first is the session pattern, chosen by how long a container lives relative to the sessions it serves. The ephemeral pattern, for example, creates a container per user task and destroys it when the task completes.

The second question is where the container runs. Anthropic's hosting cookbook, in the `anthropics/claude-cookbooks` repository on GitHub, has deployable code for three targets: local Docker, Modal, and Kubernetes. The code is under `claude_agent_sdk/hosting` in that repository, so Rahul can start from it for any of those three.